The first session of a ferry operator's timetable-planning agent ran fine, and now the developer wants to tune the deployment beyond the defaults. A web search for setting names turns up nothing that she can trust for her release.

Self-hosted Claude Managed Agents on Kubernetes installs from two Helm charts in the release archive, and each chart describes its own values in comments:

- **Server:** `kubernetes/server/chart/values.yaml` belongs to the chart that applies the database schema and runs the servers in the `cma-server` namespace.
- **Sandboxes:** `kubernetes/chart/values.yaml` belongs to the chart that runs the dispatcher and the sandbox pods in the `cma` namespace.

She decides which half of the stack her change affects, then reads the comments in the matching file. The shorter path is the sandbox chart, and the path containing `server` is the server chart.